Customer-managed encryption keys are a security feature of the Claude Enterprise plan. The organization provisions an encryption key in its own cloud provider and keeps control of that key. Anthropic then uses the key to protect the team's chats, projects, and files in Claude. The feature is one of those that Enterprise adds on top of the Team plan.